A new associate at a wealth management practice sees a polished deck generated before tomorrow's client review and asks whether the system will email it to the client, or whether he should attach it to the meeting invitation.

He should treat it as the advisor's material. The README for the Meeting Prep Agent managed-agent template in Anthropic's anthropics/financial-services repository carries a warning under the label "Not guaranteed": "this pack is for the advisor, not the client. No client-facing send." The file that the agent's `pack-writer` tier produces, `./out/briefing-<client>.pptx`, is a briefing pack to prepare the advisor before a client meeting. The template does not send it to the client, so the associate's step is to get the deck to the advisor who is leading the meeting.